**What arguments does the list method need in Claude's Files API TypeScript SDK, and do I get an array back? I'm used to calling `.forEach` on results.**

No arguments are necessary. Rather than treating the result as an array, consume `client.files.list()` as an async iterable, meaning a sequence you step through with `for await`. Each pass of the loop gives you one file object.

```typescript
import Anthropic from "@anthropic-ai/sdk";

const client = new Anthropic();

const names: string[] = [];
for await (const f of client.files.list()) {
  names.push(f.filename);
}
```

Every `f` carries `f.id`, `f.filename` and `f.size_bytes`. If you want an array, build it inside the loop as shown. Use `@anthropic-ai/sdk` 0.119.0 or later; no beta header is involved.